Federated agent access in Claude Tag is set up on two sides. In the console, an admin connects a gateway, AWS role, Google Cloud identity, or authorization server, adds the connection to a bundle, and applies it to the Slack channels where Claude should use it. A connection applies wherever its bundle applies, within the limits for channels with guests and Slack Connect channels. On the customer's side, the cloud or gateway administrator configures the system to trust Anthropic's issuer and to check that every token's subject belongs to the organization.